A short, single-shot clip does not justify leaving the reference-to-video (R2V) model, according to the UGC video pipeline in the QuickDesign skill. From the user's perspective, one `--reference-image` passed to `seedance-2.0-r2v` does the same job as the i2v model's `--image`, and staying on R2V preserves `@Image1`, `--reference-audio` and the option of several `--reference-image` inputs. Only an explicit user opt-in, or the absence of `seedance-2.0-r2v` from the registry, permits the agent to switch, and never silently, to `seedance-2.0-i2v`.